Aisha, an analyst at a property management company, counts the words in tenant questions and compares her totals with the usage figures that come back from Claude on Google Cloud's Vertex AI. The numbers do not line up, and she suspects a bug. The usage figures count tokens, which are not always the same as words. In tokenization, the first of Claude's four processing stages, Claude breaks the input text into smaller chunks called tokens. A token can be a whole word, part of a word, a space, or a symbol. The question "What is quantum computing?" illustrates this with the tokens "What", "is", "quantum", "computing", and "?". Thinking of each word as one token is a handy simplification, but Aisha should read the input and output token counts in the response for actual usage.